Start times in a ferry operator's logs look untidy. One agent is set to run every ten minutes and another once a day, yet neither begins on the exact second. The developer wonders whether his cron expressions are wrong.

This is expected for scheduled deployments in Claude Managed Agents, the beta feature that starts agent sessions on a cron schedule. To distribute load, the platform applies jitter, a shift in the real start time. Its size is up to 15 percent of the interval between runs, with a minimum of 5 seconds and a maximum of 9 minutes.

For the ten-minute job, 15 percent comes to 90 seconds. For the daily job, 15 percent would be hours, so the 9-minute maximum governs. The `schedule.upcoming_runs_at` field still lists the exact configured times.